If transcripts from a Claude app show the same lookup made more than once and the same question deliberated again, check the prompt for a request to double-check. One such request was measured on representative benchmark evals, where it pushed cost per case up by 48% through exactly those repeated lookups and that second deliberation. Its wording was "verify twice". Another app's eval may yield a different number, so a fresh measurement is needed.